**Pruning a model dropdown**

Users of a home-renovation estimator choose their Claude model from a menu, and projects run long enough that old measurements must be condensed without interrupting the chat. The backend is moving to Claude Platform on AWS, so the developer reviews each menu entry.

What the app relies on is background compaction, a Messages API beta enabled by `compact-2026-09-04`, in which the summary is requested while new turns keep flowing. Claude Platform on AWS lists no Claude Mythos model for it, so the menu's Mythos 5.1 option has to go.

Fourteen models are eligible: Claude Fable 5.2, 5.1 and 5; Claude Opus 5.6, 5.5, 5, 4.8, 4.7 and 4.6; Claude Sonnet 5.6, 5.5, 5 and 4.6; and Claude Haiku 5.5. Keeping the dropdown within that set means every choice supports the feature on this platform.